It is mid-January, and Wei notices that one of his ceramic mugs on Etsy is still tagged for Christmas. He suspects other listings carry the same leftover tags, the search words attached to each item, and he doesn't want to open them one by one.

The skill that fits is `after-season-cleanup`, part of Seasonal Planner for Etsy, a plugin listed in the Claude marketplace. It finds Etsy listings that still have holiday tags after the holiday and swaps the tags back. Its intended use is when a holiday is over and a seller asks to remove Christmas, Valentine or other seasonal tags. With the plugin added, Wei can ask Claude to remove the Christmas tags from his listings.